Linear, capped exponential and jittered backoff are the three alternatives to plain exponential reconnection delays offered by the Zoom plugin's Meeting SDK Bot (Linux) guide in anthropics/knowledge-work-plugins. Linear backoff multiplies the base delay by the attempt number. The capped form limits the delay to 30000 ms (30 s) with `std::min`. The jittered form adds `rand() % 1000` milliseconds to avoid a thundering herd.

```cpp
// Example: Linear backoff instead of exponential
int delay_ms = config.reconnect_base_delay_ms * reconnectionAttempt;

// Example: Capped exponential backoff (max 30s)
int delay_ms = std::min(
    config.reconnect_base_delay_ms * (1 << (reconnectionAttempt - 1)),
    30000  // Cap at 30s
);

// Example: Jittered backoff (avoid thundering herd)
int base_delay = config.reconnect_base_delay_ms * (1 << (reconnectionAttempt - 1));
int jitter = rand() % 1000;  // Random 0-1000ms
int delay_ms = base_delay + jitter;
```